The first prototype of a clinic's appointment assistant picks one tool request out of each reply and runs it. The developer likes that simplicity and wants requests that match it, without yet writing code for several calls arriving at once.

On the Claude API, a response can contain several `tool_use` blocks (parallel tool calls), while a `next(...)` lookup reads only the first. The single-call loop in Anthropic's tool-using agent tutorial, Ring 2, therefore pairs that lookup with a `tool_choice` setting on every request. In the Python SDK:

```python
response = client.messages.create(
    model="claude-opus-5-6",
    max_tokens=1024,
    tools=tools,
    tool_choice={"type": "auto", "disable_parallel_tool_use": True},
    messages=messages,
)
tool_use = next(block for block in response.content if block.type == "tool_use")
```

The setting appears on the first call and on the call inside the loop. The tutorial's Ring 3 loop, which processes every `tool_use` block in a response, leaves this `tool_choice` setting out.